# Exercise: find the faults in this plugin archive

An engineer plans to upload `handbook.plugin` through the Plugins API, available to Claude Enterprise organizations only. It is an unencrypted, DEFLATE-compressed ZIP file with these entries:

```text
handbook/.claude-plugin/plugin.json      {"name": "HR_Handbook"}
handbook/skills/leave/SKILL.md           frontmatter has name only
handbook/servers/directory.mcpb
handbook/assets/forms.zip
handbook/assets/latest                   symbolic link
handbook/assets/Q&A.md
handbook/a/b/c/d/e/f/g/h/i/j/k/notes.md
```

List what breaks the upload rules before reading on.

## Answers

1. **`HR_Handbook`** has uppercase letters and an underscore. A manifest `name` allows up to 64 lowercase letters (any alphabet), digits, and hyphens. The manifest is correctly the only one and correctly placed. If added, `displayName` is limited to 64 characters and `description` to 500.
2. **`SKILL.md`** needs valid YAML frontmatter with both `name` and `description`, free of XML tags like `<example>`. That holds in `skills/` and in paths the manifest lists under `skills`.
3. **`forms.zip`** is refused, as is any contained file ending in `.zip`.
4. **`latest`** fails because archives cannot contain symbolic links.
5. **`Q&A.md`** uses `&`. Paths accept letters, digits, spaces, and `_ . - / ( ) ,` only.
6. **`notes.md`** is 13 levels deep. The maximum is 12, counting the file name and the wrapping `handbook/` folder.

## What was acceptable

The `.plugin` extension is valid (so is `.zip`), STORE would have been as valid as DEFLATE, and one wrapping folder is allowed. Packaged MCP servers ending in `.mcpb` or `.dxt` may be included. All paths are relative, contain no `..`, avoid a top-level `bin/` directory, and include no pair differing only in case, Unicode normalization, or trailing dots and spaces. None nears 472 characters (wrapper included) or the 255-character file name limit.